An IT lead named Tomasz is scripting a small admin tool for his design agency. He wants one button that puts a hold on requests for a particular integration, and a second button that lifts the hold later.

Both buttons map to the beta resource `client.beta.organization.connectorRequestBlocks` in the Anthropic TypeScript SDK. A connector request block is addressed by a directory connector ID. The method that puts one in place is named `set`, and `delete` removes it:

```ts
await client.beta.organization.connectorRequestBlocks.set(directoryConnectorID, { ...params });
await client.beta.organization.connectorRequestBlocks.delete(directoryConnectorID, { ...params });
```

`set` sends POST /v1/organizations/connector_request_blocks/{directory_connector_id} and gives back a `BetaConnectorRequestBlock`. `delete` sends DELETE to that same path and gives back a `BetaDeletedConnectorRequestBlock`. In both calls, `params` stands for the request parameters.